`managed-agents-2026-04-01` is the standard beta header covering the token-preview pieces of Claude Managed Agents, and developers using the SDK in the Chat SDK × Managed Agents quickstart do not have to attach it by hand. The `event_deltas` query param, which requests text fragments while a message is written, works under that header, and so does the `accumulateManagedAgentsEvent` helper. The package that adds the header, sends the param and includes the helper is `@anthropic-ai/sdk`, which the quickstart uses at 1.0 or later.